Hana's team has written a dozen instruction packs for its documentation agent, and she is tired of editing the allowed list whenever someone adds another. Borrowing a habit from shell patterns, she tries an asterisk.

That won't work in the Claude Agent SDK. The packs are Agent Skills (`SKILL.md` files), and the `skills` list on `query()` takes exact names only. A bare `*` or a `:*` suffix such as `docs:*` makes `query()` reject the list, a check that runs from TypeScript Agent SDK 0.3.221 and Python Agent SDK 0.2.129.

To let Claude invoke every discovered skill, Hana passes the string `"all"` as the option's value in place of a list:

```typescript
const options = {
  settingSources: ["user", "project"],
  skills: "all"
};
```

For a subset, such as only the documentation skills, she must spell out each skill's name.